**`platform_telemetry_destination_auto_disabled`**

`platform_telemetry_destination_auto_disabled` is an activity type in the Claude Compliance API feed at `GET /v1/compliance/activities`. It records that a telemetry destination was disabled automatically after deliveries to it failed. From then on, no telemetry is sent to that destination until an administrator enables it again. Two related types are `platform_telemetry_destination_created`, for a destination registered for the organization, and `platform_telemetry_destination_deleted`, for one that was deleted.